**`effort` in a Managed Agents model update**

`effort` (`Effort` in C# and Go) sets the model's effort level inside an agent's `model` field in Claude Managed Agents (beta). When an update to a new model omits it, a default level for the new model applies, provided that model takes an effort level. That default might not match the model's Messages API default. Pick the level afresh, beginning with the new model's recommended level, and send it, as this Python `model` value does with `"medium"`:

```python
model={"id": "claude-opus-5-6", "effort": "medium"}
```